A forum operator moderates old posts with bulk Claude jobs and wants a one-line summary in the team chat after each run: how many worked and how many didn't. The current script downloads every result just to tally them.

The Message Batches API keeps those totals on the batch. Each Message Batch has a `request_counts` object that counts requests still being processed, plus requests with each of the four result types. It is available from `messages/batches/retrieve`. For a freshly created two-request batch it looks like this:

```json
"request_counts": {
  "processing": 2,
  "succeeded": 0,
  "errored": 0,
  "canceled": 0,
  "expired": 0
}
```

In the Python SDK, call `client.messages.batches.retrieve(batch_id)` and read `message_batch.request_counts`. After `processing_status` reaches `ended`, the chat message can report `succeeded`, `errored`, `canceled` and `expired` without reading individual results.